Claude Integrations connect apps and tools to Claude, and developers are not limited to the ready-made ones. Anthropic said on May 1, 2025 that developers can create their own in as little as 30 minutes. It named two routes: Anthropic's documentation, or solutions like Cloudflare that provide built-in OAuth authentication, transport handling and integrated deployment.